# Remote Control in Claude Code: a remote window onto a local session

Remote Control is the Claude Code feature that lets another device reach a coding session running on your own computer. The other device can be any browser open to claude.ai/code, or a phone or tablet running the Claude app for iOS or Android. A typical use is to begin a task at your desk and carry on with it from your phone, or from a browser on a second computer.

## Where the work happens

The session does not move when you switch devices. Claude continues to run on the machine where you started it, for the whole life of the session. Code executes there, and files are read and written there. What you see in the browser or the mobile app is a view of that local session. Two conditions follow: the computer must remain powered on, and the `claude` process must remain alive.

## What you can reach

Because the session is local, the environment you set up on that machine is the one you use from afar. Your filesystem, your MCP servers, your tools and your project configuration are all still available. When you work at claude.ai/code, typing `@` offers completions for file paths in your local project.

## Several devices, one conversation

Connecting a phone does not lock out the terminal. Remote Control synchronizes the conversation across every connected device, along with the progress of subagents and dynamic workflows. You can type one message in the terminal, the next in a browser and the one after that on your phone, and each device shows the same conversation.